**Python SDK: one streaming helper for both beta and normal requests. Possible?**

Yes, by picking the namespace before you stream. In the Anthropic Python SDK, a request containing `betas` goes through `client.beta.messages`, while any other request goes through `client.messages`. The Claude Cookbook's latency notebook decides by checking the request dictionary:

```python
api = client.beta.messages if "betas" in request else client.messages
with api.stream(**request) as stream:
    message = stream.get_final_message()
```

Here `client` is an `anthropic.Anthropic()` instance and `request` holds the keyword arguments. A fast mode request on Claude Opus 5.5, which carries `betas=["fast-mode-2026-02-01"]`, takes the beta path, and a request with no `betas` key uses the regular one. The streaming code after that line is shared.